**No `coordinate` on `left_click`: default to (0, 0)?**

Terse one. Python, Claude computer use tool, `computer_toolset_20260801`. I need a fallback position.

**Answer:** Don't pick a fixed point. `coordinate` is optional on `left_click`, and leaving it out means clicking where the cursor already is. Default the argument to `None` and branch on it:

```python
def click(coordinate=None):
    if coordinate is None:
        return "clicked at current cursor"
    x, y = coordinate
    return f"clicked at ({x}, {y})"
```

Call it as `click(tool_input.get("coordinate"))`, where `tool_input` is the call's `input`, so that a missing key arrives as `None`. When a value is present, `x, y = coordinate` unpacks it. This stub only returns text, so add the real mouse action for your environment in both branches.